**Retention-requiring models and workspaces without human review**

Some models normally require data retention, and a workspace can have Anthropic Human Review turned off. Under Enterprise Frontier Safeguards (EFS), a separate feature covers each of these for a platform's customer. Use of a workspace with Human Review off corresponds to `human_review_exemption`. Use of the models that normally require retention corresponds to `data_retention_exemption`. Both names appear in `programs.efs.features` on the customer's Claude Platform user profile, marked `active` or `inactive`.